# Timeline of One Query Through the Enterprise-Search `search` Skill

Anthropic's enterprise-search plugin, kept in the repository anthropics/knowledge-work-plugins, has a `search` skill that lays out an ordered workflow for Claude. Its first six steps trace a question from arrival to answer.

**Step 1: Check available sources.** Claude establishes which tools are connected before it searches anything.

**Step 2: Parse the user's query.** Any explicit filters are extracted at this point. The skill recognizes `from:` for sender or author, `in:` for channel, folder or location, `after:` and `before:` for date limits, and `type:` for the content type (message, email, doc, thread or file).

**Step 3: Decompose into sub-queries.** Each available source gets its own targeted search.

**Step 4: Execute searches in parallel.** All sub-queries go out simultaneously. In the skill's words, "Do not wait for one source before searching another." Results are captured with metadata: timestamps, authors, links and source type. A source that fails or returns an error is noted, and that failure is not allowed to block the other searches.

**Step 5: Rank and deduplicate results.** Duplicates are grouped, and results are ordered on four factors. Relevance measures how well a result matches the query's intent. Freshness lifts newer results for status and decision queries. Authority weighs the standing of the place a result came from. Completeness favors results that carry more context.

**Step 6: Present unified results.** The output is a synthesized answer with its sources attributed.

A further step in the skill covers edge cases: ambiguous queries, searches that find nothing, and partial results when some sources could not be reached.